A strategist believes spending on AI data centers will keep climbing, but she suspects the obvious stocks already reflect it. The thematic sweep in the idea-generation skill, from Anthropic's anthropics/financial-services repository, is a method for researching a theme and identifying its beneficiaries in five steps:

1. Define the thesis, for example "AI infrastructure spending accelerates through 2026".
2. Map the value chain to see who benefits directly versus indirectly.
3. Separate pure-play exposure (companies focused on the theme) from diversified exposure.
4. Assess which names are already "priced in" and which are under-appreciated.
5. Look for second-order beneficiaries that the market hasn't connected to the theme.

Steps four and five answer her worry: one sorts out the names whose prices already reflect the theme, and the other looks past them.